A data engineer's script sends a search query as content attached to a read request. The policy program that screens her traffic asks to inspect the content, and the call comes back forbidden without reaching the server.

The refusal comes from `srt-proxy`, the standalone HTTP proxy of Anthropic's Sandbox Runtime (srt). Her policy program is the decider, which rules on every request and sends `need_body` to ask for a request's body. A `need_body` for a `GET`, `HEAD` or `OPTIONS` request that carries a body is refused with `403` (deny code `bodyless_method_body`), and nothing is sent upstream. Carrying a body means a non-zero `Content-Length` or any chunked content.

Those three methods are judged without their body, so the proxy will not show the decider an empty body and then forward the real one. Her `GET` request with content met exactly these conditions.